**Q: Am I right that Coefficient SuperAgent displays its results inside Claude, so I'm not just getting a wall of text back?**

Yes, that's right. Coefficient SuperAgent, the data agent in the Claude marketplace that answers questions about company business data, presents results in three forms directly in Claude: charts, dashboards and data tables. Dashboards are interactive there, too. When you open one of your dashboards in the chat, it comes with working filters. The tool list reflects these formats, with `coeff_show_chart`, `coeff_show_data_table`, `coeff_list_dashboards` and `coeff_open_dashboard` among the tools it provides.